Ontora is a connector listed in the Claude marketplace at claude.com/marketplace/plugins/ontora. Its listing says that Ontora helps companies understand how work gets done, uncover bottlenecks and improve processes. The method it describes is collecting knowledge from a company's own employees through conversations led by AI. The marketplace page summarizes the connector this way: "Understand how your company works, uncover bottlenecks, and improve processes with knowledge from your team."